A junior developer closes a ticket or two a day and feels awkward bringing every design question to his manager. He asks what a coding assistant changes in an ordinary week. Clara Park, a software engineer at Delight.ai, answered that question about Claude Code with "Volume, mostly." She used to get through one or two tickets a day. Now she can hand something off to Claude Code, step away, and come back when it's done.

Her handling of architectural decisions changed too. Park used to take them straight to her manager or a senior engineer. She now works through them with Claude Code first and comes to that conversation with options already on the table, which she called "genuinely useful."